A spreadsheet at a dental-lab ordering company lists who must be added whenever someone creates a workspace, one of the divisions that separate projects inside a Claude Platform organization. The first two rows are always the CTO, an organization admin, and the controller, who holds the organization `billing` role.

Those rows can be deleted, because both roles carry automatic access. Organization admins get the Workspace Admin role in all workspaces. Organization billing members get the Workspace Billing role without anyone assigning it.

A third row asks for a junior accountant to be given Workspace Billing on just one workspace, and that request cannot be carried out as written. Workspace Billing cannot be assigned manually. It is inherited only from the organization `billing` role, and granting that role gives the accountant automatic access to all workspaces rather than one.